**Scheduled tasks in a Cowork project: status and removed folders**

*How do I tell whether a scheduled run worked? And if I remove a folder from the project, do scheduled tasks lose it?*

These answers hold where an organization deploys Claude Desktop with its own model provider. The project's list of scheduled tasks shows whether a one-time task's run failed, is still running or waits for you. With the project coordinator, the list gives the same status for the last run of a repeating task that is on.

Removing a folder from the project also stops scheduled tasks that Claude set up there from using it. The exception is a task's first folder, which the scheduled task goes on using.